A promotion plan, branded assets from Canva and a send staged in HubSpot are the outputs of a campaign that Anthropic shows as an example of Claude Artifacts. The starting point is numbers in Intuit QuickBooks, and the sample prompt asks Claude to address last year's weakest revenue month. Control over what is sent, and when, stays with the user. The example is labeled as made with Claude Design.